**A remote tool server goes down for two hours**

Daniel runs an overnight data-cleaning agent that relies on a tool server hosted on another machine. When that server dropped for two hours, reconnection attempts had ended long before it came back, so he wrote a script that restarts the whole session.

Version 0.3.327 of the Claude Agent SDK for TypeScript lengthened this window. It changed the background retries for MCP servers, the servers that supply tools to a session, to go on for about a day after a drop. Earlier, they lasted at most about 27 minutes.

The change has conditions. It covered most MCP servers on other machines that are reached by hostname over https, not every server. If Daniel's server is among them, upgrading to 0.3.327 or later keeps retries running through a two-hour outage.